Will this prompt, with its attached documents and long history, leave room in the context window for Claude's reply? A developer on Claude Platform can get a figure without first sending the request to find out. Estimating a request's tokens beforehand is the job of the token counting API, and the estimate can be compared with the model's window, which is up to 1M tokens depending on the model.